After his provisioning job adds an external key to his organization on the Claude API, Rafael wants the job to have that key checked. His current stand-in is to fetch the record again with `client.Organization.ExternalKeys.Get` and treat a successful read as good enough.

The Anthropic Go SDK (anthropic-sdk-go) has a dedicated method for the check. `client.Organization.ExternalKeys.Validate` validates an external key by sending POST /v1/organizations/external_keys/{external_key_id}/validate. Although the request is a POST, the method takes no body struct; its arguments are the context and the external key's ID as a string.

```go
// client is the SDK client and ctx is a context.Context.
result, err := client.Organization.ExternalKeys.Validate(ctx, externalKeyID)
if err != nil {
	return err
}
```

Rafael's job gets back a `*anthropic.OrganizationExternalKeyValidateResponse` in `result`. That type differs from the `*anthropic.ExternalKey` that `Get` returns.